Cutting the time per completed task in a Claude API workload is a subject with a published reference that can be opened and shared as a link. It takes the form of a cookbook hosted on platform.claude.com. The full address is https://platform.claude.com/cookbook/latency-optimization-latency-optimization, and the title to look for there is "Latency optimization on the Claude API".